**Which Claude Code helpers configure the status line and read web pages**

Running `/statusline` in Claude Code to configure your status line hands the job to a built-in helper agent on Sonnet, called `statusline-setup`. Reading a web page can go to a different helper, but only in sessions that use it. That helper runs on Haiku and falls back to the model of the conversation that started it when Haiku can't be used. Its name is `web-fetch`.